# Where the Java SDK differs on Claude Platform on AWS

Developers who arrive from another language meet three Java-specific points when they connect to Claude Platform on AWS.

**Two artifacts are required.** Both belong to the group `com.anthropic`. In Maven, using version 3.27.0:

```xml
<dependency>
    <groupId>com.anthropic</groupId>
    <artifactId>anthropic-java</artifactId>
    <version>3.27.0</version>
</dependency>
<dependency>
    <groupId>com.anthropic</groupId>
    <artifactId>anthropic-java-aws</artifactId>
    <version>3.27.0</version>
</dependency>
```

Gradle builds declare the same pair.

**The entry point is `AwsBackend`.** It is Java's form of the platform-specific client, which is in beta. It signs requests with AWS Signature Version 4 (SigV4), derives the base URL from the region, and supplies the `anthropic-workspace-id` header. The same client is named `AnthropicAWS` in Python, `AnthropicAws` in TypeScript, `AnthropicAwsClient` in C#, `anthropicaws.NewClient()` in Go, `Anthropic\Aws\Client` in PHP, `Anthropic::AWSClient` in Ruby, and `aws::Client` in Rust. Java sets credentials with `.apiKey()`, `.awsAccessKey()` plus `.awsSecretAccessKey()`, or `.awsProfile()`.

**The environment is read on request only.** Exporting `AWS_REGION` has an effect in Java only when the code calls `AwsBackend.fromEnv()`. That call uses the default AWS Region provider chain, which additionally checks the AWS config file and EC2 instance metadata. To name the region in code, use `.region()`.

This matters because Claude Platform on AWS clients have no default region. SigV4 signing and base URL construction both depend on one, so `AwsBackend` fails with an error when it needs a region and can't find it. An API key paired with a base URL in the `ANTHROPIC_AWS_BASE_URL` environment variable is the configuration that needs no region.